**An object-form token on a request with no beta**

A team switches its retry code to send the fallback credit token as an object but doesn't include the feature's beta on the request. Claude Platform then rejects the retry of the refused request, because object form needs `fallback-credit-2026-07-01`. The team can send that beta with the request or go back to passing the token as a string. The 400 error that flags this situation doesn't mention the beta at all: it reads `fallback_credit_token: Input should be a valid string`.